One trace kept going missing at a veterinary clinic's appointment service. The Go program asked Claude to draft the day's reminder texts as soon as it booted, and the tracing setup ran later, alongside the web server. The developer wanted that morning call recorded like the rest.

The Anthropic Go SDK traces its calls with OpenTelemetry through a tracer provider, the OpenTelemetry object that the application builds and registers. The order matters: registration has to happen before the first SDK call that should be traced. The fix is to move the setup ahead of the reminder job:

```go
exporter, err := stdouttrace.New(stdouttrace.WithPrettyPrint())
if err != nil {
    panic(err)
}
provider := sdktrace.NewTracerProvider(sdktrace.WithSyncer(exporter))
defer provider.Shutdown(ctx)
otel.SetTracerProvider(provider)
otel.SetTextMapPropagator(propagation.TraceContext{})

client := anthropic.NewClient()
// the reminder call comes after this point
```

This version prints each span to the console.